**Scopes of a Claude Code subagent's `memory` field**

The `memory` frontmatter field, which gives a Claude Code subagent a directory that persists across conversations, takes one of three scopes:

| Scope | Location | Purpose |
| :- | :- | :- |
| `user` | A folder in `~/.claude/agent-memory/` named after the subagent | Learnings that apply across all projects |
| `project` | `.claude/agent-memory/<name-of-agent>/` | Project-specific knowledge, shareable via version control |
| `local` | `.claude/agent-memory-local/<name-of-agent>/` | Project-specific knowledge that shouldn't be checked in |

The field works only while auto memory is on.